**Worked example: a desk and its reservation in the Zoom Rooms API**

An office adds a desk and lets an employee book it. The calls come from the Workspaces tag of the Zoom Rooms API, as inventoried in the partner-built Zoom plugin's `rooms.md` reference.

*Creating the workspace.* The integration calls `POST /workspaces` (`createWorkspace`), then confirms the result with `GET /workspaces` (`listWorkspaces`) or, for that one workspace, `GET /workspaces/{workspaceId}` (`getWorkspace`). It fetches the QR code with `GET /workspaces/{workspaceId}/qr_code` (`getWorkspaceQRCode`). Later edits use PATCH on `/workspaces/{workspaceId}` (`updateWorkspace`), and DELETE there removes the workspace (`deleteWorkspace`).

*Booking it.* The employee's booking and check-in take these calls:

```
POST  /workspaces/{workspaceId}/reservations
PATCH /workspaces/{workspaceId}/reservations/{reservationId}
POST  /workspaces/events
```

The first line creates the reservation (`createReservation`); GET on that path lists the workspace's reservations (`listReservations`). The second changes the booking, and its path also accepts GET to read and DELETE to remove it. Adding `/questionnaires` to that path and sending GET lists the reservation's questionnaires. The third line, `reservationEvent`, handles both checking in and checking out.

*Reviewing activity.* The employee's own bookings come from `GET /workspaces/users/{userId}/reservations` (`userListReservations`). Workspaces released by timeout appear in `GET /workspaces/released_workspaces_by_timeout`, and `GET /workspaces/usage` (`getHotDeskUsage`) reports a location's hot desk usage.

*Assigning the desk.* If the office decides to set a desk assignment, it sends PUT to `/workspaces/{workspaceId}/assignment` (`setADeskAssignment`). GET on that path reads the assignment and DELETE removes it.